**Telling apart two similarly named Claude Code settings**

When a classifier is reviewing the actions Claude takes in Claude Code, the setting responsible is a permission mode called auto mode. When most sandboxed Bash commands are being approved for you so that fewer prompts appear, the setting responsible is a sandbox mode called auto-allow. One is a permission mode and the other is part of Bash sandboxing, so the two names aren't interchangeable.